A translation agency wants an assistant that moves through project folders with shell commands, computes word-count statistics, corrects string files, and recalls each client's glossary preferences next month.

The Messages API has a tool for each need. With the bash tool, Claude requests shell commands, which run in a bash session that keeps its state between commands. With the code execution tool, Claude runs Python and Bash code in a sandboxed container, which covers the statistics. The text editor tool, defined by Anthropic, lets Claude view, create and edit text files such as the string files. The memory tool lets Claude store and read information across conversations in a directory of memory files, so a client's preferred term for "checkout" can be read again in a later conversation.